An agency developer, Siobhan, finished a server that lets Claude read her company's campaign reports. She is a regular member of the agency's Claude Team plan and wants colleagues to start using it.

Building it was within her reach, since anyone can build and host a connector using remote MCP (Model Context Protocol). Adding it to the organization as a custom connector is restricted, though. On Team plans, only Owners and Primary Owners can add custom connectors, so Siobhan has to send the server URL to one of them. Enterprise plans allow one more group: besides Owners and Primary Owners, people with a custom role that includes Manage access to Libraries can add them. Once the connector is added, each user connects to it and enables it individually.